Nobody at the surveying firm remembers whether the label on its Claude projects was created as `JobSite`, `jobsite` or `Jobsite`. The developer's parser currently tries each spelling in turn when it reads a cost report row.

The stored spelling can be looked up. An Enterprise Admin API key with the `read:project_tags` scope can list the organization's project tag keys as they're stored. That spelling is the one that rows of the Usage and Cost Analytics API show.

The distinction matters because a report request accepts a key in any case. A request with `group_by[]=tags.claude_project[jobsite]` matches the key, yet the rows can spell it differently from what was sent. After listing the keys, the developer reads each row's value with the stored key and removes the guessing. Reports by project tag are in beta under the header `analytics-usage-cost-2026-08-24`.